Midway through a workout-coaching chat, a user mentions a sore knee. The app's home-made response is to regenerate the top-level `system` prompt with a line about avoiding jumps. It currently runs on Claude Opus 4.6 and is heading to Claude Opus 5.6.

On Claude Opus 5.6, that rewrite fails the prefix check, which confirms that the `system` prompt, `tools`, and earlier messages are unchanged whenever a thinking block comes back. The default result is a 400 error. The append-only replacement, on a supported platform, is to leave the original prompt as it is and append a message with `role: "system"` that carries the new instruction. This pattern keeps prompt cache hits as well.

Timing matters. Claude Opus 4.7, 4.6, 4.5, 4.1, and Claude Sonnet 5 don't support these messages, so the coaching app should make the change when it switches models, not beforehand.